A rule that quietly never applies is the risk of ignoring a build warning when configuring the Claude Office add-in. When a statement breaks the policy grammar, the add-in discards it without any report. Its reporting does cover two other failures: action slugs (feature names) that it doesn't recognize, and a policy value that won't parse. Since nothing else catches a malformed statement, the admin should fix each warning at build time, before the configuration ships. Those warnings come from the claude-for-msft-365-install build script as it validates the `access_policies` array of allow/deny statements.